Standard data retention, and not zero data retention (ZDR), applies when Claude's Messages API connects directly to a remote Model Context Protocol server. A developer checking which Claude Platform features qualify for ZDR will find this one marked as ineligible. The feature in question is the MCP connector, currently in beta, and its data is kept under the standard policy.